**Q: I think my Claude Code plugin installed, but I'm not sure. How do I check that it's really there and working?**

Type `/` in your Claude Code session and look for the plugin's skills, which are listed under its name in the form `/<plugin>:<skill>`. With the `commit-commands` plugin, for instance, `/commit-commands:commit` should appear.

Two other places list installed plugins. The **Installed** tab in `/plugin` shows the plugin together with its scope, meaning whether it is set at the user, project, or local level. From your shell, this command prints the same list:

```text
claude plugin list
```

Its output includes `Version`, `Scope`, and `Status` lines.